**Worked example: reviewing an account with the Scalable Capital plugin for Claude**

Suppose an investor wants to look over a Scalable account without trading. The Scalable Capital plugin, found in the Claude marketplace on claude.com, links Claude with Scalable Capital for exploring a portfolio, researching securities and managing investments. This review uses the first of those purposes, and each step below is matched to the plugin's tools by their names.

The investor starts with the broad picture. Three listed tools fit by name: `get_account_profile`, `list_accessible_portfolios` and `get_wealth_overview`.

Next comes a single portfolio. The plugin lets users review holdings, performance and cash, and its tools in this area include `get_portfolio_overview`, `get_portfolio_holdings` and `get_portfolio_cash_breakdown`. When one transaction needs a closer look, the matching name is `get_transaction_details`.

Savings follow. Overnight Savings is one of the things the plugin can review, and two tools carry its name: `get_overnight_summary` and `list_overnight_transactions`. Fixed-term accounts are reviewable as well, with `list_fixed_term_accounts` and `get_fixed_term_account` as the corresponding pair. A fifth savings tool, `get_savings_plan_config`, refers to savings plans.

By this point the investor has touched seven of the eight review areas that the plugin's listing names: Scalable portfolios, holdings, performance, cash, transactions, Overnight Savings and fixed-term accounts. The eighth is market information, which the plugin also makes available for review.